# Configuration review: Bedrock credentials for Claude Desktop on 3P with SSH hosts

An administrator proposes these managed-configuration values. Developers will run Code sessions over SSH on Linux hosts.

| Key | Proposed value |
| - | - |
| `inferenceBedrockProfile` | `team-admin` |
| `inferenceBedrockAwsDir` | `~/.claude-aws` |
| `inferenceBedrockAwsCliPath` | `bin/aws` |

The proposal adds that the files in `~/.claude-aws` are links to files elsewhere, and that a `credential_process` program lives in each user's home folder.

**Profile: change it.** Code sessions over SSH to a Linux or macOS host sign in with that host's profile of the configured name. Claude's `aws` commands on the host run under it too, so the profile should have inference access only, and `team-admin` has much more. Plan the rollout as well, because every user needs the replacement profile on every host.

**Config directory: accepted, with fixes.** `inferenceBedrockAwsDir` (string, since 1.2581.0) sets the folder for AWS config and credentials. Without it, the default is `~/.aws` when no bearer token is set. A folder of their own is what the files should have, so the proposed location is fine. The links need to become regular files.

**Credential program: move it.** A `credential_process` program belongs somewhere the user cannot write, and a home folder does not meet that condition.

**CLI path: fix or remove.** `inferenceBedrockAwsCliPath` (string, since 1.13576.0) expects an absolute path to the `aws` executable, and `bin/aws` is relative. Supply the full path, or leave the key unset so that the executable is found on PATH.